`SKILL.md`, the file that Claude reads when an Agent Skill becomes relevant, has YAML frontmatter in which two fields are required: `name` and `description`. Together they make up the Skill's metadata, the part that is pre-loaded at startup for all Skills. The `name` is limited to 64 characters and the `description` to 1,024 characters, and neither may contain XML tags.